Suppose a team wants its Claude API calls to respond faster but has no eval for that workload. Trying a single change is the right route for them, and the same goes for a team with no interest in a broad comparison or no measuring budget in sight. Only when an eval covers the workload, several changes need ranking against one another, and spending on measurement is signed off or about to be, does the work qualify for the larger method, called a measured latency search.